`investigation-query`, a skill in the `employment-legal` plugin of Anthropic's claude-for-legal repository, comes with three example questions for an investigation log. The first asks what a respondent said about a particular event, the second asks where two accounts conflict, and the third asks what is missing:

```
/employment-legal:investigation-query [matter name]
What did the respondent say about the December team dinner?
```

```
/employment-legal:investigation-query [matter name]
Where do the complainant's and respondent's accounts conflict?
```

```
/employment-legal:investigation-query [matter name]
What do we still need?
```